**Hybrid search test: INC-2023-Q4-011**

Hybrid search, which merges vector (semantic) search with BM25 (lexical) search, was tested in Claude Academy's "Claude with Amazon Bedrock" course on the query "what happened with INC-2023-Q4-011?". It gave significantly better results than either method alone. Pure vector search had returned unexpected results for this query. The hybrid pipeline ranked the cybersecurity incident report first (Section 10, scoring about 0.0325), followed by related software engineering content (Section 2, about 0.0320).